**For debugging an agent I want to see the actual messages and tool calls in my exported Claude API traces. How do I get those, and can every organization do it?**

Set `traces.content_mode` to `"content"` on your OpenTelemetry telemetry destination. The spans then contain the same metadata as the default `metadata_only` mode (identifiers, timing, status, token counts), plus message and tool content. On `POST /v1/organizations/telemetry_destinations`:

```json
{
  "endpoint_url": "https://gateway.example.com",
  "workspaces": { "type": "all" },
  "traces": { "content_mode": "content" }
}
```

Not every organization can use it. An organization with a data-handling restriction, such as under HIPAA, can't choose `content`. The Claude API exports only metadata for such an organization, even to a destination that already has `content` set.